A cross-referenced finding in a Claude due-diligence memo is Claude's inference, not a quoted fact. In one biotech example, Claude Opus 5.5 combined an FDA safety-assessment request on page 187 of the 10-K with a $45M rise in R&D guidance in the 10-Q and concluded that an added safety study was likely. The study, its cost and the timeline slip were all inferred. Before acting on such a finding, ask Claude to quote both passages and walk through the inference step by step, then open the filings and confirm them.